**Q: After the first round of searches comes back, what does the agent in Anthropic's research example do with the results?**

It reviews them and searches again. In the hypothetical single-agent research example from Anthropic's guide to building effective AI agents, Claude uses the think tool, a step for deeper analysis, to spot what's missing, such as more specific data on engineering team preferences. It then runs a refined web search on engineering-specific adoption patterns and targeted SQL queries that correlate tool implementation periods with productivity changes. Claude turns to the think tool a second time to synthesize, cross-referencing implementation timelines with performance data. For the final answer, it relies on extended context capabilities to keep the full conversation context while producing consolidated results.